**When does Claude Fable 5.2's earlier reasoning go missing?**

*I send thinking blocks back untouched. Is there still any way the model ends up not seeing them?*

Two situations cause it even with unmodified blocks. The first is a model switch: Claude Opus 5 can't read Claude Fable 5.2's thinking blocks, so when a router or fallback hands the conversation to Claude Opus 5, subsequent turns proceed without that reasoning. The request still succeeds, and the dropped blocks aren't billed.

The second is an account change. The API discards Claude Fable 5.2 thinking blocks that a different account produced. To preserve them when replaying a stored conversation, send it through the account that originally produced it, or through one linked to that account.